Five places in the code get log statements when the coding agent of the AWS re:Invent 2025 demo debugs: function entry points capture inputs, the spot before a conditional captures decision data, the spot after a transformation captures results, the spot before a return captures outputs, and catch blocks capture errors. A good log carries a bracketed component or function label plus an object of relevant values, while `console.log('here')` and `console.log(data)` are marked bad for lacking context. This is the console.log strategy of `prompts/DEBUGGING_GUIDE.md` in anthropics/riv2025-long-horizon-coding-agent-demo, which is archived.